**Q: I'd like to chart how many hours I keep Claude open each week. Can I pull that from my data export?**

No. Claude records the time you have it open, but that record isn't part of a Claude data export. The record continues to be kept even if you turn off the monthly recap (the usage summary on the Reflect page), and it stays when you delete your stored recaps, yet it still isn't exported. What the export does include from this area is your saved monthly recaps, on the Free, Pro, Max, and Ultra plans that offer them. The list of chats behind each recap and your break reminder and quiet hours settings are left out as well.